Pattern 2 in `system-prompt-design.md`, the generation agent template of Anthropic's plugin-dev toolkit for Claude Code plugins, fixes several requirements for what the agent creates, alongside placeholders for the author's own metrics and structure rules. Three fixed items appear under Quality Standards and two under Output Format. With the placeholder bullets removed, they read:

```markdown
**Quality Standards:**
- Follows project conventions (check CLAUDE.md)
- Includes error handling
- Well-documented and clear

**Output Format:**
Create [what] with:
- Clear, descriptive naming
- Comprehensive coverage
```